**Disabling desktop extensions on a managed computer**

An administrator who wants Claude Desktop to run without desktop extensions needs two things to happen: existing extensions must no longer load, and members must lose the ability to install more. A single entry in the Claude Desktop policy, delivered as a macOS configuration profile or as Windows registry values, does both. That entry is `isDesktopExtensionEnabled` set to `false`, one of four keys in the sample policy for HIPAA-ready Cowork (local mode).